A photo-captioning service on EKS needs Kubernetes to place a token on disk that its pod can trade for Claude API access. With Workload Identity Federation, the Pod spec arranges that through a projected volume:

```yaml
spec:
  serviceAccountName: inference-worker
  volumes:
    - name: anthropic-token
      projected:
        sources:
          - serviceAccountToken:
              audience: https://api.anthropic.com
              expirationSeconds: 600
              path: token
  containers:
    - name: app
      image: your-registry/inference-worker:latest
      env:
        - name: ANTHROPIC_IDENTITY_TOKEN_FILE
          value: /var/run/secrets/anthropic.com/token
      volumeMounts:
        - name: anthropic-token
          mountPath: /var/run/secrets/anthropic.com
          readOnly: true
```

`serviceAccountName` selects the Kubernetes service account. The `serviceAccountToken` source sets the audience to `https://api.anthropic.com`, the expiration to 600 seconds and the file name to `token`. Mounting the volume read-only at `/var/run/secrets/anthropic.com` puts the file at `/var/run/secrets/anthropic.com/token`, which is the value given to `ANTHROPIC_IDENTITY_TOKEN_FILE`. The Anthropic SDK gets its identity token from that file and handles the exchange and refresh. This excerpt omits the variables for the federation rule, organization, service account and workspace IDs.